**How Claude asks for direction mid-task (Claude Agent SDK)**

Some tasks can be done correctly in more than one way, such as a new project where the database has not been chosen yet. An agent built with the Claude Agent SDK can check in with the user at such a point. Claude writes its questions as multiple-choice options, the application shows them, and the user's picks are passed back to Claude. These clarifying questions arrive as a call to a tool named `AskUserQuestion`, with the questions carried in the tool input.